A podcast network is porting its episode-research assistant, built with Claude Mythos Preview on the Claude API, to Claude Models on Google Cloud (Anthropic managed). Producers keep one conversation open per season, so older turns must still be summarized after the move.

Compaction handles that by replacing older context with a summary. On this platform it is in beta for the Messages API (opt in with a `compact_20260112` edit and the `compact-2026-01-12` beta header) and for Managed Agents (always on). Both support Claude Mythos 5.2, 5.1 and 5, Claude Fable 5.2, 5.1 and 5, Claude Opus 5.6, 5.5, 5, 4.8, 4.7 and 4.6, Claude Sonnet 5.6, 5.5, 5 and 4.6, and Claude Haiku 5.5. Managed Agents adds Claude Haiku 4.5.

Claude Mythos Preview is absent from both lists, so the port needs a listed model such as Claude Mythos 5.2.